`"only"` and `"except"` are the two filter types in `url_sources`, the parameter that limits which tool results can supply URLs to the Claude API's web fetch tool. Both name tools, but they differ for any tool added to the request's `tools` array later. With `"except"`, the newly added tool counts as a URL source. With `"only"`, it does not count, because it is not among the tools the filter names.